The Admin API's project tag endpoints treat an archived claude.ai project the same as any other project: its tags can be read and they can be set. A project tag is a label such as `cost_code` = `CC-4410` that groups Claude Enterprise usage and cost in reports, and the endpoints are in beta for eligible Claude Enterprise organizations. Deletion has a different result from archiving, since a request for a deleted project returns a `404` error.